Keeping a project online once a conversation has ended is the point that one Claude marketplace component makes in its description: it offers a live URL "on a persistent server that keeps them running after the conversation ends." The projects it covers are web pages, sites, apps, APIs, bots and scheduled jobs, which it is described as both building and hosting. This component is server4agent, included in the Server4Agent plugin.